**I need an allowlisted directory for Claude's browser uploads. The browser already saves files into its download directory, so is that a sensible choice?**

Pick a different one. With the browser use tool (`browser_toolset_20260801`) on the Claude API, reusing the browser's download directory as the upload directory for `file_upload` makes every file that a page causes the browser to download uploadable. Pages are untrusted input, so they would be influencing what sits inside your allowlist.

Create a dedicated upload directory that holds only files meant for the task. Have your executor, the code that carries out Claude's browser calls, resolve each path through symlinks and `..` segments and accept nothing outside that directory. `file_upload` is disabled by default, so set this up before adding `"configs": {"file_upload": {"enabled": true}}`.